The repository's monthly spend limit for PR Steward, Claude Code's feature for GitHub pull requests, blocks further work once it's reached. Either an Owner of the Claude organization raises the limit, or you wait for the first of the month (UTC). The follow-up depends on the comment. After `PR Steward hasn't started: this repository has reached its monthly spend limit`, comment `@claude steward`. After `PR Steward is paused on this pull request: this repository has reached its monthly spend limit`, push to the pull request or comment on it.